**Q: Trying to call `/v1/user_profiles` against my Microsoft Foundry resource. What am I missing?**

Microsoft Foundry doesn't offer the `/v1/user_profiles` endpoints. For a Claude in Microsoft Foundry deployment that is hosted on Anthropic, you create the user profiles, which represent your end customers, in an organization on the Claude API. That organization's credentials serve only to manage the profiles, and your requests to Claude keep using your Foundry credentials. If you also serve end customers on the Claude API, use the organization that serves them there, so each customer has a single profile and a single ID on both. A deployment hosted on Azure is a different case: contact your Anthropic account team before sending user profile IDs.